Board meetings at a housing cooperative run long, and a Java service turns the recordings' transcripts into minutes. Its developer tuned three numbers on Claude Opus 4.6: an output cap just above the longest minutes, a threshold for condensing long editing sessions, and a monthly budget derived from a characters-per-token rule of thumb.

All three numbers assume the old tokenizer. Claude Opus 5.6 can count up to about 35 percent more tokens for the same text than Claude Opus 4.6, 4.5 and 4.1, so each needs added headroom:

* `max_tokens`, written `maxTokens` in Java and PHP and `MaxTokens` in C# and Go
* compaction triggers, the points at which compaction (beta) summarizes a conversation
* cost estimates

The rule of thumb is a client-side estimate. The developer checks it against token counting on Claude Platform, using real transcripts, before relying on it for Claude Opus 5.6.